**We use Claude Platform on AWS. I figured I'd list memory stores at api.anthropic.com with a bearer key as usual. Right?**

The AWS request differs in both host and authentication. On Claude Platform on AWS, the beta List Memory Stores call goes to a regional `aws-external-anthropic` address and is signed with SigV4, using your AWS credentials:

```bash
curl https://aws-external-anthropic.$AWS_REGION.api.aws/v1/memory_stores \
    -H 'anthropic-version: 2026-10-21' \
    -H 'anthropic-beta: agent-memory-2026-07-22' \
    --aws-sigv4 "aws:amz:$AWS_REGION:aws-external-anthropic" \
    --user "$AWS_ACCESS_KEY_ID:$AWS_SECRET_ACCESS_KEY" \
    -H "x-amz-security-token: $AWS_SESSION_TOKEN" \
    -H "anthropic-workspace-id: $ANTHROPIC_AWS_WORKSPACE_ID"
```

curl's `--aws-sigv4` option signs the request, and `--user` supplies the access key ID and secret key. The session token travels in `x-amz-security-token`, and the workspace ID goes in `anthropic-workspace-id`. The version and beta headers match those in the first-party Claude API request.